**`gcloud kms keys create` for a CMEK key**

`gcloud kms keys create` makes the Google Cloud KMS key for Anthropic's customer-managed encryption keys (CMEK). The key goes in a key ring, so the first command below creates one and can be skipped when reusing a ring. `<ORGANIZATION_UUID>` is the Anthropic organization ID in lowercase. Omitting `--protection-level=hsm` gives software protection.

```bash
gcloud kms keyrings create <your-keyring-name> \
  --project=<your-project-id> \
  --location=<region>

gcloud kms keys create <your-key-name> \
  --project=<your-project-id> \
  --location=<region> \
  --keyring=<your-keyring-name> \
  --purpose=encryption \
  --protection-level=hsm \
  --labels=anthropic-org-<ORGANIZATION_UUID>=true
```